On his desk, a fund administrator has a thick packet from a new investor. Before any screening can begin, he needs the scattered details pulled into an orderly record: who the investor is, who owns and controls it, where the money comes from, and which documents arrived.

That is the job of `kyc-doc-parse`, one of two skills in the Operations plugin in the Claude marketplace. The skill parses an investor or client onboarding packet into structured KYC (know your customer) fields. It covers five areas: identity, ownership, control, source of funds, and document inventory.

Its place in the workflow is at the start. The listing says to use `kyc-doc-parse` as the first step of KYC screening, so the administrator runs it on the packet first. The plugin's other skill, `kyc-rules`, works on a parsed onboarding record and is used afterward.